**An extra field that vanishes without an error**

A product-catalog service processes descriptions in bulk with Claude through the Anthropic TypeScript SDK. Its developer adds an undocumented field to the call that fetches a batch. The code compiles and runs without complaint, but the field never reaches the API.

What happens to an extra parameter depends on the kind of request. On a `GET`, it usually travels in the query; on a `POST`, it usually travels in the body. In two cases the SDK discards it and says nothing: `DELETE` requests, and calls that define no query or body parameters themselves. `client.messages.batches.retrieve()` falls into the second group, which explains the disappearance.

The fix is to supply the value through a request option, in the final argument:

```typescript
client.messages.batches.retrieve(id, {}, { query: { baz: "value" } });
```

In this call, `id` is the batch's ID and `baz` is a placeholder name.